**Limits on `files` and `omitted_files`**

`files` and `omitted_files` are the lists of included and left-out files in `files.json`, the index of a ZIP archive from the Claude Compliance API's Artifact version download (`GET /v1/compliance/apps/code/artifacts/{artifact_id}/versions/{version_id}` with `multi_file_format=zip`). Together they list at most 21,000 files, none over 32 MiB. The `size_bytes` values (size before compression) of the files in `files` add up to at most 1 GiB.